Every address on the alert list of a self-hosted Claude Managed Agents server should get a test email once setup is done. The tool for that is the `check-mail` command of `cma-server`, which tells you if the SMTP server took the message. A Kubernetes deployment runs it like this, with the real address in place of `user@example.com`:

```bash
kubectl -n cma-server exec deployment/cma-server -- /usr/local/bin/cma-server check-mail \
  -config /etc/cma-server/config.yaml -to user@example.com
```

The Docker Compose form follows; Arm hosts use `linux_arm64` in the path.

```bash
docker compose exec cma-server /opt/cma-server/bin/linux_amd64/cma-server check-mail \
  -config /etc/cma-server/config.yaml -to user@example.com
```